Some services issue an access token in return for a signed JSON Web Token (JWT), the exchange that RFC 7523 describes. Claude Tag can carry out that exchange for Claude: it produces an RS256 signature on the JWT, trades the JWT for the access token, and places the token in the `Authorization` header of the request Claude makes. The Bundle credential type that does this is named `oauth2_jwt_bearer`. It's added through the Claude Tag API, which is in beta and limited to Claude Enterprise organizations.